Heat-tinting in a hillclimb eval report is gated on significance, so a within-noise difference from the baseline leaves its cell neutral. The renderer decides by checking the `significant` boolean of a `PairedDelta`, the per-case comparison between a version and the baseline on one criterion. An auditor can still read the underlying numbers whichever way the flag falls. They live in the hillclimb/v2 `state.json`, organised by split and metric id, under the `paired` field of each `Variant`:

```ts
{ [split]: { [metric_id]: PairedDelta } }
```